The first `user` message of a transcript may begin with, or consist entirely of, a project's instructions and memory instead of a question from a person. In Claude Tag and the new projects experience, Anthropic's servers can place such session instructions and context in a `text` block under `<session-context nonce="...">`, whose `nonce` attribute appears again in the closing tag. Claude Enterprise reviewers using the Compliance API should not infer authorship from the tag alone, because anyone writing a message can type it.